Words appear one after another in a screenwriting tool's dialogue panel as Claude produces them. The developer built this by switching on streaming in a parsing helper, then checking the returned object's class to choose between the live panel and a one-shot render. Both halves break on the `anthropic` Python SDK 1.x.

First, `parse(stream=)` is replaced by `messages.stream()`. Calls that passed the `stream` argument to `parse` are rewritten to use that streaming method. Second, any `isinstance` check against `Stream` must be retargeted, so a branch like this one needs revisiting:

```python
if isinstance(result, Stream):
    ...
```

The developer searches the project for `parse(` calls carrying `stream=` and for `isinstance` tests mentioning `Stream`, fixes each hit, and then runs the type checker and the test suite, provided the tests can run without credentials.